Repository skills are skills that a Claude Managed Agents session discovers automatically when it mounts a repository as a `github_repository` resource. They need no upload and no `skills[]` entry, but they must sit at exactly this path in the repo root:

```
.claude/skills/<name>/SKILL.md
```

Discovery works only in cloud sandboxes and depends on the `read` tool, which is on by default. The scan happens once, at session start, from the checked-out branch or commit. Because repository skills are agent instructions, only trusted repositories should be mounted.